A public aquarium's developer is upgrading the database behind the server that approves staff prompts for Claude. His plan is to pull the server offline and let the requests fail for a while.

A cleaner route exists in Inference hooks, the Claude Enterprise feature that calls this AI security server. On the Inference hooks settings page, an Owner or Primary owner turns **Enforce verdicts** off. All checks stop within about a minute, requests already in flight complete under the old setting, and the settings page remains available while he works. He should allow for that minute before shutting the server down.

The pause doesn't end by itself. Automatic recovery applies only when the circuit breaker has tripped on server failures, not to a pause someone chose. Turning **Enforce verdicts** back on belongs on his upgrade checklist as the final item.